A contractor builds a personal plugin and gives it the same name as one his client rolls out to all staff. Its tool registration fails.

At `tool.register`, Claude Code's sec-default mod refuses a plugin in the `user` tier (where a person's own plugins sit) whose name reads as a plugin the organization seats itself. Seated plugins are those in `prependPlugins` or `appendPlugins`, and ids that managed `enabledPlugins` turns on, by `true` or by a version list. The mod also refuses a name that reads as an MCP server declared in such a plugin's own manifest. The engine spells those under the plugin's scope:

```
mcp__plugin_<plugin>_<server>__
```

This check does not touch a plugin's own MCP servers. The engine connects them from the plugin's manifest, and they are not registered through `tool.register`.